**Unlinked: what the status asks of you before billing resumes**

**Unlinked** is how the Claude Console labels a user profile whose connection has ended in Linked billing, part of Claude Platform OAuth (a beta service). A connection is the record tying a customer's Claude organization to that profile. Since nothing active remains, you skip any unlink step and send the customer to approve your app again. Point that approval at the profile they already have (`uprof_…`). Creating a fresh profile would divide the customer's usage history between two records.